**If our provider doesn't return a decision on a shell command, I assume the command is held back the way Auto mode holds it. Same in Manual mode?**

No, Manual mode leans the other way. Take a Claude tab session in **Manual** mode, on Claude Desktop 19.28495.1 or later behind an LLM gateway: the session asks the model provider to review shell commands, and a command that receives no verdict (the provider's decision on that action) usually runs. Only a command that the review actually flags is reliably stopped, and in that case nobody is asked to approve it. Note the word "usually," and don't treat a missing verdict in **Manual** mode as a block.